# Pull request description: enable server-side fallback for the coding-help endpoint

**Change.** The Python service now asks the Claude API to retry refused requests on another model, using the beta server-side fallback feature.

```python
import anthropic

client = anthropic.Anthropic()

def open_stream(question):
    return client.beta.messages.create(
        model="claude-opus-5-5",
        max_tokens=1024,
        messages=[{"role": "user", "content": question}],
        fallbacks="default",
        betas=["server-side-fallback-2026-07-01"],
        stream=True,
    )
```

The request uses the beta Messages method. Next to `model`, `max_tokens` and `messages`, it passes `fallbacks="default"`, the beta value in `betas`, and `stream=True`.

**Compatibility.** The service calls the Claude API, where the feature is in beta. The other platform that offers it, also in beta, is Claude Models on Google Cloud (Anthropic managed). Our model, `claude-opus-5-5`, is one of ten supported. The other nine are `claude-opus-5`, `claude-opus-5-6`, `claude-sonnet-5-5`, `claude-sonnet-5-6`, `claude-fable-5`, `claude-fable-5-1`, `claude-fable-5-2`, `claude-mythos-5-1` and `claude-mythos-5-2`. A future model change should be checked against that list.

**Deliberately not added.** There is no logic to wipe the chat window when a second model takes over mid-response. The fallback model continues from the text that already streamed, so the earlier text remains part of the answer.

**Deliberately kept.** The refusal path stays. A request can still end in a refusal with fallback on. When `event.delta.stop_reason` on the `message_delta` event is `refusal`, no model answered, and the service discards the streamed text.

**For reviewers.** Please confirm that removal of text depends on the final stop reason alone, and that the arrival of a `fallback` content block never causes it.